**`CLAUDE_RUNNER_CHECKOUT_PATH` on the self-hosted runner**

`CLAUDE_RUNNER_CHECKOUT_PATH` belongs to Claude Code's self-hosted runner. Claude Code 2.1.319 (November 6, 2026) changed it so that each repository in a session gets its own folder. When a folder name is already taken in the session, a number is added at the end: `-2`, then `-3`, and so on.